**Q: Hi! First time dealing with Anthropic's enterprise programs. What kind of company is Enterprise Frontier Safeguards meant for, and is it self-serve?**

It isn't self-serve: a company can turn on Enterprise Frontier Safeguards (EFS), which is in beta, only after Anthropic approves it. On Claude Platform, Claude Platform on AWS and Claude Models on Google Cloud (Anthropic managed), you seek that approval by applying in the Verification Portal, the site where Anthropic takes program applications. The program is aimed at established organizations, specifically ones that Anthropic can verify from public records. Allow time in your schedule, since the review can take several weeks.